**Q: My Python script prints "None" as the cap for certain Claude Enterprise members. What's a clean way to list several people's limits?**

`None` shows up because a `null` cap means unlimited. Pass the IDs together to the Spend Limits API, confirm that each row's scope is a user, and substitute a label for the null:

```python
client = anthropic.Anthropic()

effective_limits = client.beta.organization.spend_limits.effective.list(
    user_ids=["user_01AbCdEfGh", "user_01JkLmNoPq"], limit=100
)

for effective_limit in effective_limits:
    scope = effective_limit.scope
    if scope.type == "user":
        amount = effective_limit.amount or "unlimited"
        print(f"{scope.user_id}: {effective_limit.period_to_date_spend} of {amount}")
```

Check `scope.type == "user"` before touching `scope.user_id`. A `"0"` cap is a different case, meaning included usage only. The call needs an Enterprise Admin API key with `read:spend_limits`.